A contractor named Tomasz is writing a small internal wrapper that fetches an organization's members, and he wants to know which arguments his function should expose and whether any of them must be filled in.

The Claude API's List Users endpoint, `GET /v1/organizations/users`, takes five query parameters, and none is required:

- `after_id` returns the page of results right after the object with that ID.
- `before_id` returns the page right before the object with that ID.
- `email` filters by user email.
- `limit` sets the page size, from `1` to `1000`, with a default of `20`.
- `roles[]` keeps only members whose role matches one of the supplied values.

Tomasz can make all five arguments optional in his wrapper. A call with none of them returns a page of up to 20 members with no filter applied.